**Two cost levers for a fallback model: length and speed**

An application owner wants the model that takes over after a Claude API refusal to write less and to stay off fast mode pricing, which covers any attempt run in fast mode. Server-side fallback (beta) offers a setting for each goal on that model's entry in `fallbacks`. For standard speed and prices, give `speed` the value `null`. To limit the amount written, set either `output_config.effort` or `max_tokens`.